**Found a vulnerability in MCP: what comes first**

Anyone who finds a vulnerability in the Model Context Protocol (MCP) project starts by filing a private advisory. After that report exists, maintainers can raise the matter among themselves, taking it to a Core Maintainer and then, as a second step, to a Lead Maintainer. No business-day window applies, because the response time is immediate. That internal route is the project's escalation path for a security issue.